Escalation makes sense once a Compliance API local session 503, such as an unavailable index or unreadable tags, shows up on run after run. An organization with a customer-managed encryption key should first confirm that the key works, since a failure tied to the key warrants contact only if it persists with a usable key. Service-wide incidents are posted at status.anthropic.com. When you do reach your Anthropic representative, include the failing response's `request-id` header.